# Decision guide: giving /math-proof:siege a problem as text or as a file

The /math-proof:siege skill, part of the math-proof plugin for Claude Code, accepts a problem typed after the command or the path of a file that holds it. It first removes leading NAME=value settings, then decides what the rest is.

**Does the remainder name an existing file?** A single line that, taken whole, is the path of an existing file is used as the problem file. The path may contain spaces: outer whitespace and one enclosing pair of quotation marks are ignored, and backslash-escaped spaces are read as spaces. Claude is told to check with Read or Glob, not the shell.

**Can it only be a path, with no file there?** That covers a single line ending in .md, .txt or .tex, and a single space-free token containing "/" or "\". The skill reports the absolute path it looked for, notes that the problem can be given in full as text, and stops.

**Anything else** is the problem statement, verbatim to the end of the message.

**Are opening equations safe in typed text?** Tokens such as "n=3", "N=pq", "AB=AC" and "f(x)=…" stay part of the problem, because their left side is a single letter or not all capitals, or their right side is not a whole number. Later "=" signs are mathematics too. A problem that opens with two or more capitals set equal to a whole number is better supplied as a file.

**Where will output go?** To DIR, which defaults to ./math-proof-run under the current directory and is always handled as an absolute path.